Before each test, Anselm starts his Ruby weather script by hand in a terminal and then asks Claude for Desktop about the forecast. He has never told the app that the script exists.

The script is a Model Context Protocol (MCP) server, and Claude for Desktop launches it itself once it is registered in `claude_desktop_config.json`. On macOS or Linux the registration reads:

```json
{
  "mcpServers": {
    "weather": {
      "command": "bundle",
      "args": ["exec", "ruby", "weather.rb"],
      "cwd": "/ABSOLUTE/PATH/TO/PARENT/FOLDER/weather"
    }
  }
}
```

The entry tells the app two things. There is an MCP server named "weather", and it is started by running `bundle exec ruby weather.rb` in the directory given by `cwd`. Anselm puts his project's absolute path in `cwd`, saves the file and restarts Claude for Desktop.